**Q: I'm an owner in our Claude Enterprise org. Which scope or role lets me force the primary owner out of their sessions?**

None does. The beta Admin API request `POST /v1/organizations/users/{user_id}/sign_out` refuses when the target is your organization's primary owner, returning 400 with this code in `error.details`:

```json
{
  "error_code": "cannot_sign_out_primary_owner"
}
```

Switching to the interface doesn't help. Nobody in the organization can sign out the primary owner, and that applies to the **Sign out everywhere** action on the Members page as well. The primary owner has to do it personally, by signing out their own sessions from their account settings in claude.ai.